**My app is misbehaving and I'd like Claude to dig into what's going on. What kind of monitoring data can the Expo connector reach?**

The Expo connector's observability feature covers two sources of data. With Expo Observe, the agent queries errors, metrics, traces, sessions and events. It can also read Sentry issues. For Sentry, the capability named in the connector's Claude marketplace listing is reading issues, while the five queryable kinds of data come through Expo Observe. Crashes and TestFlight feedback are also readable, though the listing places those under a separate feature called store feedback.